A format can outlast the one-off work it was made for. One Claude Code engineer, facing many open design choices before a build, had Claude lay out every decision in one place, then submitted their picks the next morning. The artifact Claude had produced was ephemeral, useful only briefly, and it had done its job at that point. Its format was retained as a skill the engineer can rerun. Kevin Martin tells the story in "How the Claude Code team uses Artifacts" (December 16, 2026) to show what can be saved before such an artifact is discarded.